Two jobs sit on Oluwaseun's desk at a small game studio. One is a brand-new scoring module with an automated test suite that says pass or fail. The other is a vague request to "make the menus feel nicer." He wants to know which one suits an approach where Claude keeps taking passes at the same prompt.

The marketplace listing for the Ralph Loop plugin names the work it considers ideal for the Ralph Wiggum technique, which is running Claude in a loop with one prompt until completion. It lists well-defined projects with clear success criteria, greenfield development (building something new) with automated verification, and any task amenable to iterative refinement. The scoring module matches the first two descriptions directly: it is new, its goal is defined, and tests verify it. The menu request, as worded, has no clear success criteria.